# Calling a plugin's helper by name

Before merging, Wei wants the security helper from his team's Claude Code plugin to run now, without waiting for Claude to delegate. He needs to know what to type.

The helper is a subagent, a separate assistant defined by a Markdown file under `agents/`. Claude Code names a plugin agent `<plugin>:<name>`. The `<name>` part comes from the frontmatter `name` field, or from the file name when that field is missing.

In `my-plugin`, the file `agents/security-reviewer.md` contains this frontmatter line:

```yaml
name: security-reviewer
```

The agent is therefore `my-plugin:security-reviewer`. To invoke it explicitly, Wei uses the form `@agent-<plugin>:<name>`:

```text
@agent-my-plugin:security-reviewer
```

Had the author left out `name`, the result would be identical here, since the file name supplies `security-reviewer`.